Every match in a studio's mobile game produces a stream of events, and on launch weekends dozens of staff refresh their dashboards at once. The backend developer on call worries that heavy incoming data and many simultaneous readers will slow every query down.

The Claude Marketplace listing for ClickHouse Cloud, a fully managed analytical database, speaks to both worries under the heading Real-Time Analytics. On the incoming side, it says the service can ingest millions of rows per second, where ingesting means taking new data into the database. On the reading side, it says the service handles "the most heavily concurrent workloads", meaning workloads in which many operations run at the same time. The listing claims that both happen "without compromising query speed." These are the listing's statements about the product.